The anthropics/launch-your-agent repository, which holds a Claude Code skill for building on Claude Managed Agents, describes itself as a reference implementation. Its README states its status in these words: "Reference implementation. Not maintained and not accepting contributions." The repository is licensed under Apache 2.0, and the README's header carries the matching SPDX identifier `Apache-2.0`.